**I use Claude on my own, no company account. I assumed hooking up PubMed meant writing code against an API. Is there an easier way?**

No code is involved for an individual Claude user. The PubMed connector, which lets Claude search and read from the PubMed database of biomedical research, is switched on in your settings in three steps:

1. Open Settings > Connectors.
2. Find "PubMed".
3. Click "Connect".

After that, you can ask in ordinary language, for instance "Show me research on CRISPR gene editing from the last month." The Messages API route does exist, but it is meant for developers building applications that search PubMed programmatically.